**Q: What do the feedback and marketing examples on Claude's product overview page look like?**

A: Anthropic's page shows illustrative demos labeled "Opus High." In one, Claude reads 128 messages in the #feedback Slack channel and 46 support threads and survey replies in Gmail, ties themes to roadmap items, and writes a digest in Microsoft Word. In another, it reads 214 replies under the Gmail label [survey] and 183 mentions in #brand-mentions, groups the feedback into themes with counts, and writes a Word readout with priorities first. A design example has Claude open Brand-guidelines.pdf from Google Drive before designing anything, then deliver one proof sheet of three 4:5 social posts for the Fall Readout: a stat, a headline and a trend.